An engineer at an energy analytics company has locked down the containers where her agent runs commands. In her design notes she writes that all agent-written code executes inside those containers, and she asks a colleague to confirm before launch.

For self-hosted Claude Managed Agents, where the company hosts the server as well as the sandboxes, that note is wrong. A feature called dynamic workflows lets agents write scripts that run in the server's own process, outside any sandbox. The isolation of her containers covers the shell and file tools that workers run, but it doesn't cover these scripts.

Dynamic workflows are on by default, so they apply to her deployment without her having enabled anything. Securing `cma-server` is her company's responsibility, and her security review should include how workflows run on that server.